**Which custom skill calls carry beta headers**

Creating, listing and deleting custom skills takes no beta header in version 2.x of the Anthropic Python SDK, because the Skills API at `client.skills` is generally available there. Running a skill in a message is handled differently in the Claude Cookbook's October 15, 2025 tutorial: its `test_skill` helper goes through `client.beta.messages.create` and names three betas, one each for code execution, the Files API and skills. They are supplied in the `betas` argument.

```python
# Management: no beta header in SDK 2.x
client.skills.list(source="custom")

# Passed as betas= to client.beta.messages.create
betas = ["code-execution-2025-08-25", "files-api-2025-04-14", "skills-2025-10-02"]
```